**The team-level topic of the Myrealtrip and AICX session**

The Myrealtrip and AICX session at Code with Claude was described as going beyond its case study of airline refund fee calculation. Its description on claude.com said the session would then "extend the same lens to teams." The planned discussion concerned what an AI-native operating model looks like when the bottleneck is no longer writing code but deciding what to ship.